Default buffering of tool input is how the Claude Messages API paces `tool_use` blocks in a stream. Each key and value in the block's `input` is held until it is complete. At that point the API emits the pair as multiple `content_block_delta` events containing chunked partial JSON. While the model is still generating a value, there might be delays between streaming events.